**Diagnostic Guide: When an Embedded Zoom SDK Misbehaves**

The Web SDK Embedding guide in the Zoom plugin, a partner-built Claude plugin in Anthropic's knowledge-work-plugins repository, matches three embedding problems to three remedies.

| Symptom | Remedy given in the guide |
|---|---|
| Camera or microphone blocked | Check the iframe's `allow` attribute |
| SharedArrayBuffer error | Add the COOP/COEP headers |
| Cross-origin errors | Configure CORS properly |

**Blocked camera or microphone.** The `allow` attribute is the thing to inspect. The guide separately shows a way to read the current permission state, using `navigator.permissions.query({ name: 'camera' })` and `navigator.permissions.query({ name: 'microphone' })`. Each query reports a `state` that is 'granted', 'denied' or 'prompt'.

**SharedArrayBuffer error.** Three features depend on SharedArrayBuffer, according to the guide: gallery view, virtual backgrounds and 720p sending. COOP stands for Cross-Origin-Opener-Policy and COEP for Cross-Origin-Embedder-Policy, and both are HTTP response headers. A site served by Nginx adds them inside a `location /` block:

```nginx
location / {
  add_header Cross-Origin-Opener-Policy same-origin;
  add_header Cross-Origin-Embedder-Policy require-corp;
}
```

A Node.js application built on Express sets the same values in middleware that ends by calling `next()`:

```javascript
app.use((req, res, next) => {
  res.setHeader('Cross-Origin-Opener-Policy', 'same-origin');
  res.setHeader('Cross-Origin-Embedder-Policy', 'require-corp');
  next();
});
```

**Cross-origin errors.** The table lists these in a row separate from the SharedArrayBuffer error, and the remedy it gives is proper CORS configuration.